When an MCP server's response gives no metadata URL in its `WWW-Authenticate` header, a Model Context Protocol (MCP) client MUST construct well-known URIs itself. It first requests `/.well-known/oauth-protected-resource` followed by the MCP endpoint's path, and then the same well-known URI at the root. This probing is only the fallback: a `resource_metadata` URL parsed from the header is used whenever one exists. A server needs only one of these mechanisms, but the 2026-07-28 MCP specification says clients MUST support both for Protected Resource Metadata (RFC 9728) discovery.